**I keep mixing up the two recording paths on a Zoom Contact Center engagement. Which one checks the status and which one controls the recording?**

The plural word is for checking and the singular word is for controlling:

```
GET /contact_center/engagements/{engagementId}/recordings/status     EngagementRecordingStatus
PUT /contact_center/engagements/{engagementId}/recording/{command}   engagementRecordingControl
```

The GET with `recordings` polls an engagement recording's status, and it belongs to the Engagements tag. The PUT with `recording` controls the engagement's recording through the `{command}` path parameter, and it belongs to the Call Control tag. The Contact Center endpoint inventory in the partner-built Zoom plugin for Claude therefore lists them in different tables, even though both paths start from the same engagement.